One card in an amusement park's internal plugin gallery spills several paragraphs over its neighbors. The author insists the summary they wrote was two sentences long.

Both observations can be right. An uploaded plugin manifest allows a `description` of 500 characters, but that limit does not bound what the Plugins API for Claude Enterprise returns. The plugin object's `description` can be the full `description` of one of the plugin's skills instead of the manifest's text. It can then exceed 500 characters, and it can differ from `.claude-plugin/plugin.json` in the downloaded files.

The gallery should shorten the text at display time and store the field without a 500-character cap. To show the author's exact manifest wording, the developer can download the version with `GET /v1/organizations/plugins/{plugin_id}/versions/{version}/content` and read `.claude-plugin/plugin.json` there.